**Q: My colleague flies through work with Claude Code while my sessions are a slog. She says it's her CLAUDE.md. Can one file matter that much, and what would I put in it first?**

She may well be right. Context is often what separates a frustrating Claude Code session from a productive one, and CLAUDE.md is how you supply it. It's a Markdown file in your project's root that Claude Code reads automatically at every session start.

Begin with three things: your stack (say, Next.js 15 with Tailwind), your preferences (such as named exports), and your commands (such as `pnpm test` for running tests). It doesn't need to be complete on the first day. Add to it as you work.